`budget_tokens`, non-default sampling parameters and assistant prefill each return a 400 from the Claude API on Claude Haiku 5.5, and they tend to arrive in code ported from Claude Haiku 4.5. A prefill is an assistant turn placed at the end of `messages`. The sampling parameters should be removed. The prefill gives way to a final user turn plus structured outputs. The budget is replaced by adaptive thinking with an effort level:

```json
"thinking": {"type": "adaptive"},
"output_config": {"effort": "medium"}
```